Claude Tag is Claude working inside a team's Slack channels. An organization Owner sets it up by giving it its own accounts to the tools the team uses, so it arrives in a channel already able to act. Channel members have no setup of their own to do. Anyone in the channel can tag Claude into a problem by typing `@Claude` in a message that says what they need.